A 400 in response to a mid-outcome `user.message` or a follow-on `user.define_outcome` in Claude Managed Agents (beta) can come from the state of the session. An outcome is a goal graded against a rubric, and normally it can be steered by message. While the session waits on the client or is paused at its budget, however, it takes settle events only. Those states appear as `stop_reason: requires_action` and `budget_reached`. One exception: with async tools, steering usually gets through at `requires_action`.